Archive Tunnel Certificate, from the Claude API's research-preview Tunnels API, can be called with curl as a POST that sends no body. The shell variables `TUNNEL_ID` and `CERTIFICATE_ID` fill the path, `Content-Length: 0` marks the empty body, and the API key goes in a bearer `Authorization` header. The beta header shown is required.

```bash
curl https://api.anthropic.com/v1/tunnels/$TUNNEL_ID/certificates/$CERTIFICATE_ID/archive \
    -X POST \
    -H 'Content-Length: 0' \
    -H 'anthropic-version: 2026-10-21' \
    -H 'anthropic-beta: mcp-tunnels-2026-06-22' \
    -H "Authorization: Bearer $ANTHROPIC_API_KEY"
```